The Claude Console's setup files for customer-owned storage on Amazon S3 name one Anthropic AWS account: `804820989669`. Customer-owned storage is the bucket that your organization supplies for Enterprise Frontier Safeguards (EFS), a beta feature of Claude Platform. The setup creates IAM roles, and the account named in your setup file is the one expected to assume them. When you review `AssumeRole` calls in AWS CloudTrail **Event history** in `us-east-2`, use that account number as the value to match.